**Q: So I was tidying up my project directories, and now the terminal running `claude remote-control` prints `Session failed: working folder not found:` with a path in quotes. What did I break?**

Claude Code couldn't start a session because no folder exists at the quoted path. The `claude remote-control` command runs the server for Remote Control, the feature that lets claude.ai/code or the Claude mobile app reach sessions on your machine. Your next step depends on the state of that server:

- **It is still running:** restore the folder and start the session again, or stop the server.
- **It has exited:** run `claude remote-control` again from a folder that exists.

This wording applies from v2.1.318 on. Earlier versions showed `Session failed: spawn error:` with an `ENOENT` message instead.